**Our Claude agent gets only a handful of jobs a day. Can the self-hosted worker be kicked off by an event?**

It can. Claude Managed Agents self-hosted sandboxes (beta) support triggering workers from webhooks, which is one of several deployment patterns for the environment worker, the process on your infrastructure that claims sessions and runs their tool calls:

1. An always-on worker.
2. Workers triggered from webhooks.
3. One sandbox per session, launched with the Helm chart on Kubernetes, a spawn script, or the SDK poller.

A `self_hosted` environment acts as a work queue, so a new session waits there until a worker claims it. When no worker is connected, the session stays queued rather than failing.